**Q: I assumed a permission on a whole connector could only be about using its tools, so `use` or `always_allow`. Is that all there is in the Anthropic provider's role permissions?**

No, connector-level grants have a wider vocabulary. In the `anthropic_rbac_role_permissions` data source of the Anthropic Terraform provider (public beta), which lists one RBAC Role's permissions, both `connector` and `all_connectors` grants can carry any of three sorts of `action`. One is a tool-access action, `use` or `always_allow`. Another is the scope action, `grant`, which concerns the role receiving OAuth scopes when tokens are minted for a connector. The third is an authentication-method action, `interactive` or `managed`. The kind limited to `use` and `always_allow` is `connector_tool`.